**Git-synced updates to member-owned plugins (January 7, 2027)**

Git-synced updates to member-owned plugins can, as of a Claude Platform change on January 7, 2027, wait for their content scan. During that wait, the member keeps the version of the plugin they already have. The change concerns plugins that members own and updates that arrive through Git sync.